**I granted Screen Recording, but Claude Code shows the macOS permissions prompt again every time it tries computer use. What am I missing?**

Probably a restart. Computer use in the Claude Code CLI needs Screen Recording permission so Claude can see your screen, and macOS may require Claude Code to be restarted after you grant it. Quit Claude Code completely, then begin a new session.

Should the prompt still return, check the permission itself. Open **System Settings > Privacy & Security > Screen Recording** and look for your terminal app. It needs to be both present in the list and enabled.